Raising a number to a power took an agent a failed attempt when nothing told it which syntax a tool accepted. Its first try with the caret, `^`, produced an error, and the rewritten form `10000 * (1 + 0.05/12)**(12*3)` worked because the tool evaluates Python, where `**` is the exponent operator. Afterward the agent suggested stating in the schema that Python syntax is used. The input concerned was `expression` on the undocumented `calculator` tool, in the sample report of the Claude Cookbook "Tool evaluation" notebook of September 10, 2025, whose code selects `claude-sonnet-4-6`.